A hook declared in a Claude Code skill's frontmatter stays silent early in a session if neither you nor Claude has invoked the skill yet. Its end point is tied to the conversation: exiting removes it, and so does leaving through a command like `/clear` or `/resume`. When that is longer than you want the hook to last, the field that provides earlier removal is `once`.